Claude Fable 5.2 input tokens cost $8 USD per million and its output tokens cost $40 USD per million. On Claude Opus 5.5, the matching prices are $4 USD and $20 USD. Prompt cache reads don't change in a move between these two models: each charges $0.20 USD per million tokens. That cache read figure is specific to the models named, because the price differs by model.